Resolution and Triage note are two Claude Security fields that are shown only if a finding was resolved. The Resolution is one of Marked fixed, Fixed by a merged pull request, or Dismissed, and a finding can be dismissed as a false positive, an accepted risk, a duplicate, or for another reason. The Triage note is optional. Claude Security is available in beta for users on Enterprise plans.